When a client of a grant-writing assistant on Amazon Bedrock can't be found in Anthropic's list of qualifying customers, the developer wonders which version she searched and whom to ask next.

The list is the eligibility list for Enterprise Frontier Safeguards (EFS), the feature that keeps retained prompts and responses in customer-controlled storage. Every version that the Python SDK's beta call returns carries an ID, a file size in bytes and a SHA-256 value:

```python
import anthropic

client = anthropic.Anthropic()

page = client.beta.user_profiles.eligibility_lists.list(
    policy="efs_edc_20261119",
    limit=1,
)

for version in page.data:
    print(version.id, version.file.size_bytes, version.file.sha256)
```

Those three fields describe the newest list. For the lookup itself, her company's Anthropic account team has a script that looks for an end customer in the downloaded list. If the client still isn't on it, that account team is the one to ask.